The flashcards skill in Anthropic's law-student plugin is explicit about its limits: it calls itself "Not a full SRS system", SRS meaning a spaced-repetition system. What it offers is simple Leitner-style buckets, stages that cards move between, which it describes as "Good enough to study, light enough to maintain." Its advice on alternatives is "If you want Anki, use Anki", and it presents itself as the option for a quick drill while the student is in chat.